**Why can't two sessions on my worker's filesystem share a store?**

*They'd be reading the same memories anyway, so I figured one folder could serve both.*

It can't work that way. In self-hosted Claude Managed Agents environments (memory stores are in beta), both sessions need the store at the same path, for example `/mnt/memory/user-preferences/`. Two sessions therefore cannot mount the same store on one filesystem at the same time.

The fix is a separate filesystem for each session. Running one sandbox per session provides that automatically, with no extra step for memory isolation. You don't need more machines for this, since a single host can run many such sandboxes side by side, each with its own copy of the store.